Insider risk has a counterpart when the actor is a coding agent: prompt injection. Instead of relying on social engineering awareness training and reporting paths, the check shifts to the tool call and the network boundary. Prompt injection is the fourth of four agentic risks, following leaked credentials and privilege abuse, unvetted dependencies and extensions, and data exfiltration. Anthropic names all four in "The enterprise guide to securing coding agents."